**The original project after an upgrade in Claude**

The original of an upgraded Claude project should be kept. Deleting that original permanently deletes its chats, and the same chats disappear from the new project as well. Upgrading therefore doesn't make the original safe to remove. As with any deleted classic project in Claude, there is no way to restore the project or its chats, files, and instructions afterward.